Before her design team installs any third-party add-on, Ingrid, who leads the group, asks two questions: who wrote it, and has anyone confirmed who that person is? A designer has proposed a plugin that connects AI assistants to shadcn/ui components.

The plugin is Shadcn UI, a Model Context Protocol (MCP) server listed in the Claude marketplace, and its page answers both questions. It is made by Janardhan Pollle, and its developer tier is shown as "Verified." According to the marketplace, Verified plugins come from developers whose identity Anthropic has verified. The label therefore concerns the developer's identity: Anthropic has verified who the maker of Shadcn UI is. Ingrid can find both details on the listing at https://claude.com/marketplace/plugins/shadcn-ui, next to the developer tier field and the "Made by" line.